**A poisoned support ticket got past our setup in a tabletop exercise. What would have caught it?**

*In our scenario, a ticket tells the agent to send the customer list to an outside address. The tool call is allowed by policy, so it goes through. We run self-hosted Claude Managed Agents.*

Risk detection is built for this case. It is a feature of self-hosted Claude Managed Agents servers in which Claude reviews your agents' sessions every day, alerts you to high-risk behavior, and can pause risky agents automatically. Permission policies decide each tool call before it runs, so nothing stops a call they allow. Risk detection reviews what the agent actually did, which lets it report risky actions that your policies permitted. The review happens after the agent has acted.